**Is `create()` the only way to send a message from Rust?**

*Porting a chat feature to Rust. So far I only know `create()` in the Claude API SDK, and I assumed partial output meant writing my own HTTP handling. Is that right?*

No, the Claude API Rust SDK has streaming built in. The streaming counterpart of the non-streaming `create()` is `create_stream()`, which you call on `client.messages()` with your request parameters:

```rust
let mut stream = client.messages().create_stream(params).accumulate().await?;
```

Here `client` is your SDK client and `params` is the request. The part that starts the streaming request is `client.messages().create_stream(params)`. The `accumulate()` call, placed before `.await`, makes the stream also build the final message. You then read events one at a time with `stream.try_next().await?`. Keep in mind that the SDK doesn't retry a stream after it starts.